# Questions and answers: after CAISey replies to the onboarding question

During onboarding in Anthropic's Claude for Financial Advisors plugin, once CAIS is connected, Claude is told to ask CAISey, CAIS's assistant, one example question about interval funds. The plugin's CAIS onboarding rules also say how to handle what follows.

*Why might an advisor find an unfamiliar thread in CAISey?*

The example question becomes one of the advisor's own threads in their CAISey history. For that reason the rules have Claude say that it asked CAISey and that the thread is now there, so an advisor who doesn't remember opening it is not surprised.

*What happens to the bracketed numbers in CAISey's answer?*

They stay in the text. Beneath the answer, Claude is to give the citation for each number a single time.

*Where do the citations come from, and how are they written?*

They are taken from the `citations` list of that same answer. The format is the one that `ask-caisey.md` sets in "Reading an answer", with a citation ID, a file name and pages:

```
[1] [CAIS citation <citation_id>: <file_name>, page <pages>]
```

*What if CAISey cannot answer the question from its material?*

When CAISey says that its material doesn't cover the interval fund question, there is no example to show. According to the plugin's rules file, `providers/cais/new-advisor-example.md`, CAISey has given that reply where CAIS held no content from CAIS IQ, which is CAIS's education content.